**Q: I heard that mistakes by Claude Code and Computer Use are basically free in both cases. True?**

That overstates it, and the two aren't rated the same. In the comparison made in the Claude Academy course "Claude with Amazon Bedrock," the cost of an error is very low for Computer Use, while for Claude Code it is low but not negligible.

Both still count as agents doing high-value, low-risk tasks, meaning complex problems where mistakes are manageable. Coding qualifies because errors can be caught and fixed without catastrophic consequences. Agents should be avoided for high-stakes decisions where errors could have serious economic or safety impacts.